Picking up a session on a different device is possible when both the session and its files are stored in the user's Claude account. Anthropic described that arrangement on July 7, 2026, saying the sessions "and their files are saved to your Claude account, so you can pick them up on any device." The statement applies to the remote sessions of Claude Cowork, a beta capability.